**Which credential lists project tag keys?**

Before a script can read an organization's project tag keys from the Claude Admin API, it needs the right kind of key. Two properties matter: the key is an Admin API key at the organization level, and it has been given the scope named `read:project_tags`. That combination is what the List Project Tag Keys endpoint, `GET /v1/organizations/apps/project_tag_keys`, accepts. Access also depends on the organization, because this beta API is offered to eligible Claude Enterprise organizations.